**Why a hook's exit 2 seemed to do nothing**

If a Claude Code hook exits 2 and nothing changes, check which event it's on. Only `terminalSequence` survives from `StopFailure` and `Interrupt` hooks, whose other output and exit code are dropped. Both exit code and stderr are discarded for `Notification` and `Setup`, and the exit code is disregarded for `InstructionsLoaded`. Stderr lands in the debug log for `DirectoryAdded`, because the directory has been added already. The original text still shows when the hook is on `MessageDisplay`.